The `plugin_` prefix begins the entries of `plugin_ids`, the array of Plugin identifiers returned by the Claude API's beta Get Bundle Plugins endpoint for a Claude Tag Bundle. A typical entry is `plugin_01JyHfbRkZvD1gW7oTqXc3Ne`. There is one exception: an entry that was added in claude.ai can have another form. Code that reads the array therefore cannot count on every string carrying the prefix.